While learning backend work, a bootcamp student named Kwame wants a reusable Claude Code prompt that critiques whichever source file he names, without pasting the code in by hand.

The `@` syntax includes a file's contents in a slash command, which is a Markdown file containing a prompt for Claude. It can be combined with an argument placeholder: `$1` stands for the first value typed after the command name, so `@$1` refers to the file at that path. The command-development skill of Anthropic's plugin-dev plugin gives this file:

```markdown
---
description: Review specific file
argument-hint: [file-path]
---

Review @$1 for:

- Code quality
- Best practices
- Potential bugs
```

When Kwame types `/review-file src/api/users.ts`, Claude reads `src/api/users.ts` before processing the command. Giving a different path points the same review at a different file.